# Frequently asked questions: can my application use Claude's fallback credit?

**What does the feature save me?**
Suppose a Claude model refuses a request and you retry it on a different model. If the retry carries the credit token from the refusal, Claude Platform bills it at cache read prices, so you avoid paying to cache the same conversation a second time. There is no single rate to quote, because the price of a cache read depends on the model.

**Is it generally available?**
No. Fallback credit is in beta and needs the header `fallback-credit-2026-07-01`. In the Python SDK, call the beta Messages endpoint and list the header in `betas`:

```python
import anthropic

client = anthropic.Anthropic()
response = client.beta.messages.create(
    model="claude-opus-5-5",
    max_tokens=1024,
    cache_control={"type": "ephemeral"},
    messages=[{"role": "user", "content": "How do I prevent buffer overflows in C?"}],
    betas=["fallback-credit-2026-07-01"],
)
```

**Which models are listed as supported?**
Ten: `claude-fable-5-2`, `claude-mythos-5-2`, `claude-fable-5-1`, `claude-mythos-5-1`, `claude-fable-5`, `claude-opus-5-6`, `claude-opus-5-5`, `claude-opus-5`, `claude-sonnet-5-6` and `claude-sonnet-5-5`.

**Where does it run?**
The beta covers the Claude API, Amazon Bedrock (bedrock-runtime included), Claude Platform on AWS, Microsoft Foundry, and both the Anthropic managed and Google managed versions of Claude Models on Google Cloud.

**Who does the token belong to on Bedrock?**
Amazon Bedrock has no workspaces, so the token is bound to your caller identity. The same rule applies to Claude Models on Google Cloud (Google managed).